Grace works at a logistics firm on a Claude Enterprise plan that manages access with custom roles. Her teammate follows his local Claude Code sessions from his phone, but when she types `/remote-control` she sees:

```text
Remote Control is disabled by your organization's policy
```

Her roles are the thing to check. Claude Code Remote Control connects claude.ai/code or the Claude mobile app to a session on her machine. When an Enterprise organization manages access with custom roles, a user's roles must grant two permissions: the cloud sessions permission and the **Claude Code remote control** permission. If either one is missing, `/remote-control` shows that message.

Grace asks an Owner to check her roles and add whatever is missing at **Organization settings > Roles** (claude.ai/admin-settings/roles). On Enterprise, an Owner must also have enabled the Remote Control toggle in Claude Code admin settings.